# From a finished Python driver to a working agent

A podcast fact-checking tool has its browser class ready: `MyBrowser`, a subclass of `BetaAbstractBrowserToolset20260801` built on the developer's browser wrapper `backend`, plus a `url_policy` function that refuses unwanted addresses. What's missing is something to pass actions and results back and forth.

The tool runner in the Anthropic Python SDK runs that agentic loop. The browser toolset for Claude's browser use tool is in beta. Open the driver in a `with` block, put it in `tools`, and iterate over the streams. Setting `run_tools_eagerly=True` lets a browser call start before the response ends.

```python
client = Anthropic()
with MyBrowser(backend, url_policy=url_policy) as browser:
    runner = client.beta.messages.tool_runner(
        model="claude-opus-5-6",
        max_tokens=1024,
        tools=[browser],
        messages=[
            {"role": "user", "content": "Open example.com and tell me the page heading."}
        ],
        stream=True,
        run_tools_eagerly=True,
    )
    for stream in runner:
        print(stream.get_final_message())
```